Having just downloaded a compressed archive to her laptop, Hana, a computer science student working on a video project for class, wasn't sure how to unpack it or where the next commands should be run.

Her archive was the Zoom Video SDK for Linux x86_64. The Zoom plugin's Qt5 dependencies guide, in Anthropic's knowledge-work-plugins repository, makes extraction the first setup step:

```bash
tar -xf zoom-video-sdk-linux_x86_64.tar.xz
cd zoom-video-sdk-linux_x86_64
```

The first command unpacks the archive, and the second moves into the `zoom-video-sdk-linux_x86_64` directory, where setup continues. The location matters because the next step uses relative paths: it copies the bundled Qt5 libraries with `cp -r samples/qt_libs/Qt/lib/* lib/zoom_video_sdk/`. After that copy, Hana still has to create unversioned symlinks and set the library path.